Server-managed settings can declare a `headersHelper` on a plugin marketplace's `url` source, meaning a command whose JSON output Claude Code sends as HTTP headers. When it runs depends on the session. In an interactive session where Claude Code asks for approval, the command runs only after the user approves the delivered settings. In one where Claude Code skips that dialog, the command runs without asking.